Two Linux hosts run the same Claude Enterprise MCP tunnel, and after a test tool call only the first shows fresh activity. Verification isn't finished. Ask the member to have Claude use the connector's tool again, and continue until the second host has a new entry as well, unless your procedure specifies which install to test. The same rule covers several clusters. On each Docker Compose host, the entry you want is `request completed` in the proxy's log:

```bash
docker compose logs --since 2m mcp-proxy | grep "request completed"
```